**We built on message threads. Which compaction is open to us?**

*Our Claude API app uses message threads, and the conversations are getting long. A colleague drafted a loop that requests a summary on demand. Should we merge it?*

Not for the conversations that use threads. Compaction on demand, the kind where your code sends a request for a summary and swaps the returned block in, is not available with message threads. The general advice to prefer on-demand compaction applies only wherever it is available, and threads are an exception.

Look at compaction at a token threshold instead, which is the kind under which message threads are covered. There the API compacts when input tokens reach the trigger you set. It is also in beta and uses a different beta header from the on-demand kind.